`anthropics/anthropic-sdk-java`, the GitHub repository of the Claude Java SDK, contains a longer raw-schema sample for structured outputs, the feature that makes Claude's response follow a JSON schema. The file is `StructuredOutputsRawExample.java`, located in `anthropic-java-example/src/main/java/com/anthropic/example/`. It constructs a nested schema that includes arrays and descriptions, which goes further than a flat object of string and boolean fields.